**We wrap every user message in a 2,000-word system prompt. Aren't we the ones writing Claude's instructions?**

*Customers have a text box, but our prompt is far longer than anything they type.*

For classification on Claude Platform, the text box decides that question. When end customers (your own customers) can type their own requests, the instructions to Claude are open-ended, even though your product adds a system prompt. Instructions are limited only if customers click, pick an option, or supply content while you alone write the instructions.

A non-promptable offering is one that reliably limits the instructions, the output, or both, and reaching that classification takes guardrails in the product. A system prompt alone isn't enough. If your customers can also get back whatever they ask for, the offering is promptable.